**Q: Our analytics team keeps its work in Hex. Is there some way to pull answers out of it without leaving Claude?**

There is a Hex listing in the plugins section of the Claude marketplace that covers this. It connects Claude to your Hex workspace, and its stated purpose is to give you data insights directly in Claude. The listing's tagline is "Answer questions with the Hex agent", and its page has an "Add to Claude" link. The connection is to your Hex workspace, and once it is in place you can ask for data insights from within Claude. The listing's address is claude.com/marketplace/plugins/hex.